**Q: I'm new to MicroPython. When I send a `try:`/`except:` block to my M5Stack board over serial, one line at a time, it just keeps indenting and never runs. What am I missing?**

You need paste mode, the REPL's way of accepting a whole block at once. According to the m5-onboard skill in Anthropic's cwc-makers plugin, sending `try:`/`except:` line by line makes the MicroPython REPL (the interactive prompt on the device) accumulate indentation forever.

The working sequence has three parts: send Ctrl-E to enter paste mode, send the block, then send Ctrl-D to execute it. The skill's helper `mpy_repl.py` wraps this sequence, and `install_apps.py` likewise uploads files through the REPL in paste mode.